**Between-tool notes on Claude Sonnet 5.5: length sets the block type**

Between-tool notes are the user-facing remarks Claude Sonnet 5.5 writes between tool calls about what it just found and what it is doing next. Their length determines how the Claude API returns them. A short remark is a `text` block. A note that runs past a sentence or two is a progress-update `thinking` block, and at the default `thinking.display` setting that block's text is empty.